`max_tokens: 0`, the Claude API setting for a prompt cache pre-warm (writing the cache with no output), has a fixed list of rejected combinations. Each one produces an `invalid_request_error`:

- `thinking.type: "enabled"`, the extended thinking setting accepted only on Claude 4.6 and earlier models and on Claude Mythos Preview
- `stream: true`
- `output_config.format`
- `tool_choice` of `{"type":"tool"}` or `{"type":"any"}`
- use within a Message Batches request

Adaptive thinking and `output_config.effort` are not on the list and can be sent to match real traffic.